**Retry classification of the "bound to a different conversation" error**

"The block is bound to a different conversation" appears in a Claude API 400 when a resent `thinking` block no longer matches the system prompt, tool list or earlier messages it was produced with, as on Claude Opus 5.6 or Claude Sonnet 5.6. It belongs among the non-retryable errors. An unchanged body is rejected on the second attempt and on every later one, so the request itself has to be altered. Token counting offers no way around it: a `count_tokens` call can come back with this same 400.